The tres-rollup-review skill, in the TRES Finance plugin for Claude Code, considers an existing rollup rule ineffective only when two conditions hold together: the rule has produced almost nothing, and it matches almost nothing now. A stale-looking filter gets a different treatment. If, for example, a `methodId` no longer matches new transactions, Claude is told to say exactly that and to give the produced-versus-current numbers, rather than labeling the rule "useless".